**What a custom connector lets Claude do**

A custom connector is a remote Model Context Protocol (MCP) server added to Claude by its URL, available on Free, Pro, Max, Ultra, Team, and Enterprise plans. The server gives Claude tools, and those tools can do three kinds of things: read data from applications; create, modify, or delete data; and take actions on the user's behalf. The service behind a custom connector is unverified, so these abilities call for precautions before and during use.